**IP allowlist API and Security center: December 9, 2026 updates**

The IP allowlist became manageable through the Admin API on December 9, 2026, in beta, with read and replace operations. It covered Claude Console organizations as well as Claude Enterprise (claude.ai) organizations. A separate update that day moved Security center out of beta for Claude Enterprise organizations.